A developer setting up a travel-itinerary agent sees a `404` scroll past while creating it from a Markdown file, and he assumes that his local install is broken. He is running self-hosted Claude Managed Agents and used the `ant` CLI:

```bash
ant apply --yes quickstart-agent.md
```

The output begins with a warning that the command `could not determine the organization and workspace`, along with the `404` error. On your own server, that warning is expected. `ant apply` prints it first and then goes on to create the agent, so no reinstall or configuration change is called for.

He can continue by looking up the new agent's ID, here for an agent named Quickstart agent:

```bash
AGENT_ID=$(ant beta:agents list --format raw \
  --transform 'data.#(name=="Quickstart agent").id' --raw-output)
```